**I'm setting up Claude Code through npm on Windows and PowerShell throws a `SecurityError` about scripts being disabled. Is the package corrupted?**

A bad package isn't what this error points to. PowerShell's execution policy is refusing to load the `.ps1` launcher scripts that npm creates for its commands. During the install, the message names npm's own launcher:

```text
npm : File C:\Program Files\nodejs\npm.ps1 cannot be loaded because running scripts is disabled on this system.
```

If the npm install went through and you then type `claude`, the same error can appear with `claude.ps1` as the blocked file. Three fixes exist: allow locally created scripts for your user, call `npm.cmd` or `claude.cmd`, or install Claude Code with the PowerShell installer in place of npm.